**First week writing Go, and I've been asked to call Claude through Amazon Bedrock. What do I fetch?**

Anthropic's Go SDK supports Bedrock, and this command gets the package:

```bash
go get github.com/anthropics/anthropic-sdk-go/bedrock
```

A second package comes into play if you try Anthropic's example that lists the models available on Bedrock, because that example also relies on AWS's own Bedrock client:

```bash
go get github.com/aws/aws-sdk-go-v2/service/bedrock
```

One caution applies if your model is numbered 4.6 or lower. Those Claude models don't support API version `2026-10-21` on Bedrock, the latest Anthropic SDK sends it by default, and such requests can return a 400 error.